`resources.github_repository.checkout` is an optional attribute of the `anthropic_beta_deployment` resource in the Anthropic Terraform provider. It selects the branch or commit to check out, through a nested `branch` or `commit` attribute. For a branch, `branch.name` holds the branch name. Without a `checkout`, the repository's default branch is used.

```terraform
github_repository = {
  url      = "https://github.com/<owner>/<repo-name>"
  checkout = { branch = { name = "<branch-name>" } }
}
```